An agent that begins calling its tools sooner and checking its own results more often after a model upgrade is showing an expected change if the upgrade went from Claude Sonnet 4.6 to Claude Sonnet 5. Readier tool use and readier self-verification loops are the two signs of a more agentic default. Between these two models, the one with the more agentic default is Claude Sonnet 5.